An integrations developer's agent needs a command-line tool to log in to a service that the tool has never contacted before, and its request went to a human even though automatic approvals are on. NVIDIA OpenShell does this on purpose.

In the OpenShell v0.1.2 policy advisor guide, kept unmodified in anthropics/claude-quickstarts, the prover (the gateway's check on each proposed policy change) reports `credential_reach_expansion` when a proposal grants a binary credentialed reach to a (host, port) it could not reach before. The guide treats new authenticated reach as a stated intent change. The reviewer therefore confirms whether the binary should be able to authenticate to that host at all. Any prover finding blocks auto-approval, so the proposal stays `pending`, and the agent waits for the decision with `GET /v1/proposals/{chunk_id}/wait`.